A podcast producer's developer already receives Zoom webhooks and now wants to know, second by second, which guest is speaking. He expects to find that information in the feed he has, since an event is an event.

That expectation has a name in the Zoom plugin for Claude's event-subscription guide: the misconception "All Events Are the Same". Different Zoom event systems provide different event types. Webhooks carry meeting lifecycle events such as a meeting starting or ending, whereas an in-meeting event like `onActiveSpeaker` comes from the Meeting SDK, and audio streams and transcripts come from RTMS, the real-time media pattern.

The guide's solution is to choose the event system that fits the use case, using its comparison of latency, scope, setup complexity and best use. For the developer, that means deciding which data he needs first and then picking the system that provides it.